The Python SDK method `client.messages.count_tokens` can measure a Claude conversation that uses thinking. Pass `thinking={"type": "adaptive"}` and include the earlier assistant turn as a `thinking` block (its text and `signature`) followed by a `text` block. This call targets Claude Opus 5.6:

```python
import anthropic

client = anthropic.Anthropic()

response = client.messages.count_tokens(
    model="claude-opus-5-6",
    thinking={"type": "adaptive"},
    messages=[
        {
            "role": "user",
            "content": "Are there an infinite number of prime numbers such that n mod 4 == 3?",
        },
        {
            "role": "assistant",
            "content": [
                {
                    "type": "thinking",
                    "thinking": "This is a nice number theory question. Let's think about it step by step...",
                    "signature": "EuYBCkQYAiJAgCs1le6/Pol5Z4/JMomVOouGrWdhYNsH3ukzUECbB6iWrSQtsQuRHJID6lWV...",
                },
                {
                    "type": "text",
                    "text": "Yes, there are infinitely many prime numbers p such that p mod 4 = 3...",
                },
            ],
        },
        {"role": "user", "content": "Can you write a formal proof?"},
    ],
)

print(response.json())
```

The result is an estimate with a single total, such as `{ "input_tokens": 88 }`.